**`actor.groups` and `source.client` both need a default policy**

`actor.groups` and `source.client` are two fields in an Inference hooks request (Claude Enterprise only) that can be null or absent, and an AI security server should have a default policy for each. With `actor.groups`, a missing value says the user's groups aren't known, which is different from an empty list showing that the user belongs to no group. With `source.client`, it says the app either isn't known or is none of the five kinds: mobile, desktop, web, command-line tool, or code editor extension.